**Version pinning in an Agent Skill's one-off commands**

Version pinning means naming the tool version inside the command itself. In an Agent Skill, it applies to one-off commands, the calls to existing packages that are written directly in the `SKILL.md` instruction file. These commands should carry a pinned version so that they behave the same over time. With `npx`, the runner for npm packages, the version follows the package name after an `@`:

```bash
npx eslint@9.0.0
```